**Q: I inherited an MDM profile for Claude Desktop that sets `requireCoworkFullVmSandbox`. I was going to copy it into our new profile. That's a current key, right?**

No, it is deprecated. `requireCoworkFullVmSandbox` is the managed configuration key for requiring a full VM sandbox, and the Claude Desktop configuration changelog listed it as deprecated under v1.3036.0, released on 2026-04-16. It did not appear among the baseline keys listed under that version, a set that did include the Cowork-prefixed `coworkEgressAllowedHosts`, an array of strings for allowed egress hosts. Treat `requireCoworkFullVmSandbox` as a deprecated key when you review the inherited plist or registry settings.